**Q: In the Kotlin MCP weather server, if someone passes "ny" in lowercase for state alerts, do I need to fix the case myself? What does the helper return?**

The helper handles the case. In the Kotlin Model Context Protocol (MCP) weather server tutorial, `getAlerts` is a suspend extension function on Ktor's `HttpClient` that uppercases the state in the request path to the National Weather Service API:

```kotlin
suspend fun HttpClient.getAlerts(state: String): List<String> {
    val alerts = this.get("/alerts/active/area/${state.uppercase()}").body<AlertsResponse>()
    return alerts.features.map { feature ->
        """
            Event: ${feature.properties.event}
            Area: ${feature.properties.areaDesc}
            Severity: ${feature.properties.severity}
            Status: ${feature.properties.status}
            Headline: ${feature.properties.headline}
        """.trimIndent()
    }
}
```

The response is read as `AlertsResponse`, a `@Serializable` data class with a `features` list. Each alert feature becomes one formatted text string in the returned `List<String>`.